**Does the order of `tags` matter in hill-climb results? I've been sorting them alphabetically, and trimming long prompts to save space.**

Stop doing both. In the `results.jsonl` rows that the `/claude-api hillclimb` report reads, `tags` is an ordered list, and its first element, `tags[0]`, is the primary grouping key. Sorting `["topic-a", "hard"]` alphabetically would move `hard` to the front and group the case by difficulty instead of by topic. Put the label you want cases grouped under first.

As for the prompt, the `prompt` field should hold the complete text, since the report shows it.

```json
{ "prompt_id": "case_17", "rep": 0,
  "prompt": "...full prompt text...",
  "tags": ["topic-a", "hard"] }
```